**Troubleshooting: structured outputs in a Claude application that uses tools**

Structured outputs have two parts: JSON outputs (`output_config.format`), which shape Claude's response, and strict tool use (`strict: true` on a tool).

**Symptom: tool inputs are invalid even though the request sets `output_config.format`.**
The response schema was never meant to cover tool calls; it applies to Claude's direct output. Set `strict: true` on the tool to get guaranteed schema validation on tool names and inputs. You can keep JSON outputs in the same request, or use either feature alone.

**Symptom: the parser finds no JSON in a request that uses both features.**
Claude may have called the tool first. In that case the response contains a `tool_use` block, whereas the schema-following JSON comes in a `text` block. Check the type of every block instead of assuming which one you received.

**Symptom: a response occasionally fails to match the schema.**
This can happen in rare cases. If the model is later than Claude 5.5, look at the stop reason, which can tell you when it occurred.

**Symptom: you are unsure whether your model supports the feature.**
Compare the model ID with the supported list:

- Fable: claude-fable-5-2, claude-fable-5-1, claude-fable-5
- Mythos: claude-mythos-5-2, claude-mythos-5-1, claude-mythos-5, claude-mythos-preview
- Opus: claude-opus-5-6, claude-opus-5-5, claude-opus-5, claude-opus-4-8, claude-opus-4-7, claude-opus-4-6, claude-opus-4-5-20251101
- Sonnet: claude-sonnet-5-6, claude-sonnet-5-5, claude-sonnet-5, claude-sonnet-4-6
- Haiku: claude-haiku-5-5, claude-haiku-4-5-20251001